A client in an immigration clinic has asked Tomás where her case stands. He prepares a written update for her, then wonders whether that update counts as contact worth recording or is only an internal work product.

In the legal-clinic plugin, part of Anthropic's claude-for-legal repository on GitHub, the update comes from `/status client`, which produces a client-facing status summary. The record of contact is kept by `/client-comms-log`, a skill that maintains one append-only communications log per case. Its integration guidance says that when such a summary is produced, Claude should offer to log it. The stated reason is that these summaries often go to clients, so they are part of what the clinic has told the person.

If Tomás accepts, the skill has Claude show him the formatted entry and ask for confirmation before anything is written to the case's `log.md`.